Omitting `clear_thinking_20251015` from a Claude API request leaves thinking preservation to a default that depends on the model class. For Claude Opus 4.1 and earlier, Claude Sonnet 4.5 and earlier, and Claude Haiku 4.5 and earlier, that default retains thinking only for the turn in progress. `clear_thinking_20251015` is the thinking block clearing strategy of context editing, a beta feature that manages `thinking` blocks from earlier assistant turns.